A developer has inherited the security review at a comic-book reader app company. Several sign-offs in claude.ai carry notes from a colleague who moved to another team. Some notes are outdated, and he is tempted to wipe those sign-offs and start over.

With **Can manage**, a setting in a custom role's **Security posture** row, he can replace and delete comments on the Security posture page, including comments that other members saved. He can also clear attestations. **Can view** allows none of these changes.

Clearing has a permanent cost. It deletes the attestation's comment, whoever does the clearing, and the deletion cannot be undone. If the goal is only to update the wording, replacing the comment addresses that directly. Before he clears an attestation, he should copy any text from its comment that the team still needs.